# The life of a Message Batch

A Message Batch is a group of Messages requests submitted to the Message Batches API for asynchronous processing. Its life has four stages.

## Submission

Every request carries a `custom_id`, which must be unique within the batch. Once submitted, the batch is fixed and nothing in it can be modified. A developer who needs a change cancels the batch and submits a replacement. In the Python SDK:

```python
import anthropic

client = anthropic.Anthropic()

message_batch = client.messages.batches.cancel(
    "msgbatch_01HkcTjaV5uDC8jWR4ZsDV8d",
)
```

Cancellation might not be immediate. The batch's `processing_status` first reads `canceling` and later `ended`.

## Processing

Each request is processed independently, and no data leaks between requests. When one fails, the others continue unaffected. Processing can last as long as 24 hours, with many batches done earlier. Duration varies with batch size, current demand and the developer's request volume. It is possible for a batch to reach the 24-hour mark unfinished and expire.

## Results

Each request's `result` field reports one of four outcomes: it `succeeded`, `errored`, was `canceled` or `expired`. An `errored` result includes further information about the error. Because results need not follow submission order, the `custom_id` is what links an outcome to its request. A meaningful value such as `invoice-1042` makes that match easy.

## The download window

Results remain downloadable for 29 days. The count starts at `created_at`, the moment the batch was created, and not at `ended_at`, when processing finished. Time spent processing therefore comes out of the window, and after 29 days the results can no longer be downloaded.